An empty file list right after a Claude Managed Agents session goes idle may just mean the request arrived early. Output files take roughly 1 to 3 seconds to be indexed, so calling the Python SDK's `client.beta.files.list(scope_id=session.id, betas=["managed-agents-2026-04-01"])` too quickly can return nothing. One or two more attempts is the recommended handling. The lag is measured from the `session.status_idle` event.